**Decision Guide: Choosing a Screenshot Pruning Strategy**

This guide covers `cfg.image_prune_strategy` in computer-use-best-practices, a reference implementation in Anthropic's claude-quickstarts repository. Pruning removes old screenshots from the conversation. Summarization is the server-side step that condenses the conversation once input tokens cross a trigger. The setting takes three values: `"interval"` (the default), `"none"`, which disables pruning entirely, and `"simple"`, which keeps the last N images and exists to show cache-hostile behaviour for comparison.

The README's test is whether pruning actually prevents a summarization. Carrying an already-cached screenshot for one more turn costs almost nothing, while dropping it forces a re-cache of everything after it. By the README's estimate, the drop pays back only after the image would otherwise have been read on the order of ten more times.

**Are the tasks consistently short?** Short, screenshot-light tasks that never approach the trigger are cheapest with no pruning at all. The README recommends this setting, with summarization left as a rare safety net:

```
image_prune_strategy="none"
```

**Are the tasks consistently long and visual?** Pruning wins when images alone would push the run over the trigger. One inexpensive rollover, meaning a drop back to the minimum image count, every `cfg.image_prune_interval` images is much cheaper than a summarization. It is also dramatically faster even at similar dollar cost, since the summarization sub-call generates its output tokens slowly. Lower `image_prune_interval`, and keep summarization for the text that pruning cannot remove.

**Does neither description fit?** The defaults are tuned so that screenshot-heavy runs prune before reaching the trigger and screenshot-light runs do neither:

```
image_prune_min=3
image_prune_interval=40
autocompaction_trigger_tokens=150_000
```